Before going to a site that is new to it, Claude stops and asks the user for permission. On websites that a person trusts, such as the calendar and CRM in a call logging workflow, approving again and again can be avoided for those specific domains. The way to do so in Claude in Chrome, the browser extension offered on all paid plans, is to grant site-level permissions.